A platform lead at an online furniture retailer suspects that a few developers lean heavily on the team's AI coding tool while others barely touch it. She also wants to compare work done with the tool against work done without it.

Contribution metrics in Claude Code, which Anthropic introduced in public beta on January 29, 2026, integrate with GitHub to surface three data points:

- **Pull requests merged:** PRs (proposed code changes) created with and without Claude Code assistance.
- **Code committed:** lines of code committed to the team's repositories with and without Claude Code assistance.
- **Per-user contribution data:** information for identifying adoption patterns across the team.

The first two give her the with-and-without comparison, for pull requests and for lines of code. The third addresses her suspicion about uneven use, because it breaks contributions down by person.